The sweep report template of the privacy-legal policy-monitor skill (anthropics/claude-for-legal) gives each gap a fixed set of fields. A REQUIRED gap, where the policy misrepresents current practice, lists its source file or output type, a plain description of the new practice, a quote of the current policy or "No coverage", what is missing or inconsistent, and suggested language naming the section to add it to. An ADVISABLE gap, where the policy is silent, lists its source, a description, the current policy quote or "Silent", and suggested language.